**I just triggered my Anthropic deployment by hand, so `last_run_at` in the Terraform data source should show that run now, shouldn't it?**

It should not, because manual runs do not update that attribute. In the `anthropic_beta_deployment` data source of the Anthropic Terraform provider, `schedule.cron.last_run_at` is the time the most recent scheduled run actually started. The value is null until a scheduled run completes, so a deployment that has only been run by hand still shows null there. Once set, the timestamp is preserved after the deployment is archived, which means an archived deployment continues to report when its last scheduled run started.